**My threaded Claude request came back with `stop_reason: "pause_turn"`. I sent a user message saying "keep going" and it was rejected. How do I resume?**

Send no message at all. While a turn on a message thread (beta) is paused, the API rejects a new `user` message. Resume with a continue request from the paused response's `id` and an empty list. In Python, with `paused` as that response:

```python
resumed = client.beta.messages.create(
    model="claude-opus-5-6",
    max_tokens=1024,
    messages=[],
    thread={"type": "continue", "previous_message_id": paused.id},
    betas=["message-threads-2026-08-12"],
)
```

Repeat any other fixed fields the thread uses, such as `thinking`. Should this request return a 404, replay the full conversation in a new create request, and include the paused response in it. Requests that enable Resumable Messages (beta) follow other steps.